Admin API keys, which look like `sk-ant-admin01-...`, cannot call the Compliance API session endpoints. This holds for both families: the local session endpoints, covering sessions on users' machines, and the remote session endpoints, covering sessions in the cloud. A request authenticated with an Admin API key returns 403 Forbidden. Both families are also read-only. Claude Enterprise organizations call them with a Compliance Access Key that has the `read:compliance_user_data` scope.